`ccr_session_feedback_submitted` is an activity type in the Compliance API feed (`GET /v1/compliance/activities`). It records that a user sent Anthropic feedback on a Claude Code session and included either part of the session's transcript or the ID of a model response in it. `session_id`, such as "cse_01HX...", names the session that the feedback is about. Not every such report produces this activity.